# The draft skill for law school clinics

Anthropic's claude-for-legal GitHub repository contains a plugin called legal-clinic, built for law school clinics, where students supervised by clinical professors provide free legal services. Its draft skill produces a first draft of a common clinic document, such as a motion, letter, petition or declaration. It works from practice-area templates (asylum applications, eviction answers, protective order petitions, demand letters) and applies jurisdiction-aware formatting.

The skill states its own rationale. Students spend enormous time on first drafts, yet the educational value lies in analysis and strategy rather than in formatting a caption or writing "Dear Judge." Generating the first draft from case notes and templates is meant to send the student's time to the thinking. The result is explicitly a starting point and not final work product: the student analyzes and revises it, and the professor reviews it before anything goes anywhere.

Two inputs feed each draft. The clinic's settings come from this file:

```
~/.claude/plugins/config/claude-for-legal/legal-clinic/CLAUDE.md
```

It holds the practice areas, the practice-area templates, the jurisdiction (state, local court and any local rules that were ingested) and the supervision style. The facts of the matter come from the case notes or intake summary.

With those loaded, the skill instructs Claude to match the document type to a template, gather the facts, apply the jurisdiction's formatting and write the draft with inline `[FACT NEEDED]`, `[VERIFY]` and `[UNCERTAIN]` flags. The output carries a prominent AI-assisted label, a review checklist for the student and routing to supervision.